**Running only some cases of a Claude Code plugin eval suite**

There are two ways to select part of a suite in `claude plugin eval` (Claude Code v2.1.269 or later). Selecting by label uses the `--tag` flag, and a single matching label is enough for a case to run. Those labels come from the `tags` list in the case's `prompt.md` frontmatter, which is empty (`[]`) unless you fill it. Selecting by glob pattern uses `--case`, which is matched against the case's `name` field. The report identifies each case by that same `name`, and a case that sets none takes its directory name.